**Effort, model and prompt levers compared in one `hillclimb` search**

Effort, model and prompt wording were the three levers tried in Anthropic's first tau2-bench retail search, run September 6, 2026, with the Claude API skill's `hillclimb` command. The first two delivered the savings: `low` effort on Claude Opus 5, then a switch to Claude Sonnet 5 at `low`. Prompt edits really did alter the agent's behavior but brought no gain that lasted. For this workload, cost per task depended on how many turns a task took and on the cached prefix re-read each turn, not on the wording.